**Before I rotate the token on our chart-created MCP tunnel, should I copy the tunnel ID into `values.yaml` so setup doesn't provision a fresh one?**

You don't have to do that to avoid a duplicate. In Anthropic's Helm chart for MCP tunnels on Claude Platform (research preview), the setup component saves the tunnel ID in the `mcp-tunnel` Secret when it creates the tunnel. Whenever setup runs again, whether for a token rotation or an ordinary upgrade, it reuses that stored ID and never creates a second tunnel. This applies to installs with programmatic access, the mode in which the setup component runs. To rotate, increment `tunnel.tokenVersion` (it starts at `"1"`); the new token is issued on the next upgrade.